**Worked example: a Team admin sets up Claude Science in Claude**

Priya administers a research group on a Team plan. The organization's data and compliance configuration is supported, and it doesn't have HIPAA, FERPA, customer-managed encryption keys (CMEK), or zero data retention for Claude Code. In the standalone Claude Science app, she had turned off "Allow members to access Claude Science work previously saved on their computer."

**Before Set up.** Her earlier choice carries over, so **Allow members to add previous Claude Science app work** is off. Had she left the app's setting alone, the new one would be on.

**During Set up.** She opens **Organization settings > Claude Science** and selects **Set up** to turn on Claude Science (beta). On this first pass, the setting for adding app work starts on regardless of her earlier choice. She wants to finish configuring before old projects arrive, so she turns it off there.

**A limit of that choice.** One researcher also has a personal Claude account. Priya's setting doesn't stop him from adding the group's app work to that account, and such a copy would follow the personal account's settings instead of the organization's.

**Rebuilding the configuration.** The group used Modal and a custom connector in the app. Those settings don't come over, and NVIDIA BioNeMo NIM settings wouldn't either. Since most app settings stay behind, she reviews plugins, connectors, network access, and memory.

**Allowed websites.** Her members send her their lists of allowed websites, and she adds those sites for the organization.